**Telling Claude that your MCP server transfers files**

A connector whose tools only return files to Claude announces this with an empty object, as below (other members of the response aren't shown):

```json
{
  "supportedVersions": ["2026-07-28"],
  "capabilities": {
    "extensions": {
      "io.modelcontextprotocol/files": {}
    }
  }
}
```

If the tools also receive users' files, replace `{}` with `{ "upload": {} }`. Don't add `download` in either case, because that setting belongs to the client. The entry sits in `capabilities.extensions` of your answer to `server/discover`, and its key names the experimental File Uploads and Downloads extension, `io.modelcontextprotocol/files`.